**Q: So lead-finder sorts customers by total revenue and calls the biggest ones the best, right?**

That is mistaken. When the lead-finder skill in Anthropic's Small Business plugin derives an Ideal Customer Profile (its description of a business's best customers), it ranks customers by value rather than by revenue alone. The formula in its reference guide is:

```
value = total revenue x tenure in years, discounted for slow payment
```

The guide's reasoning is that a customer worth having "pays well, pays on time, and stays," so the ranking takes all three into account. Total revenue covers paying well, tenure in years covers staying, and the discount for slow payment covers paying on time. A large account can therefore rank below a smaller one.